`insertAll` is BigQuery's streaming insert endpoint in the REST API. The bigquery-api skill in anthropics/claude-tag-plugins documents its path (project `{p}`, dataset `{d}`, table `{t}`) and a sample body:

```
POST /projects/{p}/datasets/{d}/tables/{t}/insertAll

{"rows":[{"insertId":"dedupe-key","json":{"col":"val"}}]}
```

Each entry in `rows` pairs an `insertId` with a `json` object of column values. The call returns `insertErrors` per row, and it is not transactional.